Anthropic's guide "Using LLMs to secure source code" (May 27, 2026) cites a team scanning open-source packages that built a verification step to help close the loop. The step scanned the package, generated a proof of concept (PoC), and then deployed a mock application that used the package and triggered the PoC. The team summed up its view this way: "Validation is the biggest holdup and the PoC is the validation."